Three workspaces with similar names belong to a car-wash booking service, and only the new one should have its Claude data encrypted under the company's verified AWS KMS key. The Organization Admin wants to get this right the first time.

There is no second try. On Claude Platform, attaching a customer-managed encryption key (CMEK) to a workspace can't be undone, and the key can't be removed or replaced. In the Claude Console:

1. Select the workspace from the dropdown menu at the top of the Data retention page.
2. Under **Encryption key**, select the key and click **Save**.
3. Select the checkbox confirming that you have read the CMEK documentation, then click **Confirm**.

Organizations with legacy zero data retention have extra steps. If the key is later deleted, Anthropic can't recover the data it protects.